Marta keeps the books for a small landscaping firm and spends part of every week with PDF invoices and quotes. She already works in Claude Desktop and wonders whether it can reach proper PDF tools, so that she can stop switching between programs.

The Avanquest PDF API Extension is built for that connection. It is a plugin listed in the Claude marketplace, under claude.com/marketplace/plugins, and it takes the form of an MCP server, the component through which Claude Desktop gets access to a set of outside tools. In this case the tools come through the Avanquest PDF API. Marta can find the listing at claude.com/marketplace/plugins/avanquest-pdf-api-extension, where an "Add to Claude" link opens in a new tab.